**Q: Quick check before I ship: I've heard a stdio MCP server must never print to stdout, and an HTTP one needs auth once it's reachable from other machines. True?**

Both are true under the quality checklist in the mcp-builder skill's Node/TypeScript SDK v2 guide in anthropics/skills. Nothing should write to stdout in a stdio server, because stdout carries the protocol. Status messages go to stderr instead:

```typescript
console.error("example-mcp-server running on stdio"); // stderr: stdout carries the protocol
```

For HTTP servers, the checklist has two items. They should keep Host/Origin validation, and they should add bearer auth when they are exposed beyond localhost. The condition about exposure applies to the bearer auth, while Host/Origin validation is listed for HTTP servers without that condition.